When a Zoom webinar attendee needs to speak, the host has two options in the Web SDK. A temporary unmute comes from `allowAttendeeTalk(userId)` and ends with `disallowAttendeeTalk(userId)`. Panelist status, which allows video and audio, comes from `promoteAttendee(userId)` and is reversed by `demoteAttendee(userId)`. The Meeting SDK webinars reference in the Zoom plugin for Claude marks these methods as host only and calls them on the object returned by `client.getWebinarClient()`.

```javascript
// Web SDK (host only)
const webinarClient = client.getWebinarClient();

// Allow attendee to talk (temporary unmute)
await webinarClient.allowAttendeeTalk(userId);
```